**New token stored: what else needs refreshing?**

Putting a new token on the Docker Compose host of a Claude Enterprise MCP tunnel creates one follow-up task, and so does introducing a new certificate authority (CA). In both situations, take a fresh copy of the directory that stores the connect token and the TLS key, along with the CA key unless you use your own server certificate. Keep that copy encrypted. The task is renewing the backup of `data/`.